After a server reboot, a garden-center catalog agent makes no progress. The Ruby service rejoined the session, loaded the history, marked every old event as seen and now waits for new ones.

Skipping seen events can hide a question that was never answered. In Claude Managed Agents, a tool call whose `evaluated_permission` is `:ask` is paused for your decision, and reconnecting does not remove the need for a `user.tool_confirmation`. While reading history through `client.beta.sessions.events.list(session.id)`, the service should look for any `ask` that has no confirmation and no result, and answer it like a live one:

```ruby
# past is the unanswered tool-use event found in the history
client.beta.sessions.events.send_(
  session.id,
  events: [{
    type: "user.tool_confirmation",
    tool_use_id: past.id,
    result: approve(past) ? "allow" : "deny"
  }]
)
```

The `approve` method is the service's own logic. It should deny when nobody is watching the run, and never allow every paused call.